Three options exist for handling multiplicity across a trial's 2–5 secondary endpoints, which use the Intent-to-Treat population: hierarchical testing in a specified order, a Bonferroni/Holm adjustment, or leaving the analyses unadjusted and exploratory. A primary endpoint is not adjusted, unless there are several, in which case the adjustment method or testing hierarchy must be specified. The primary result is also subject to per-protocol, complete case, unadjusted and alternative missing data sensitivity analyses. These rules come from Anthropic's clinical-trial-protocol skill in anthropics/life-sciences.